**Worked example: checking a research assistant's dependencies before moving it to Google Cloud**

Tomás maintains a research assistant built on the Messages API. His company wants billing through Google Cloud, so he checks each dependency against Claude Models on Google Cloud (Anthropic managed), where Anthropic runs the Claude API and Google Cloud handles access and billing.

*Core APIs.* The Messages API and the Models API are both supported, as are Claude Managed Agents and Claude Code, which he might adopt later.

*Tools.* The assistant uses the web search tool, the web fetch tool, the code execution tool and three custom tools. All are available. Web search and web fetch each include dynamic filtering, web domain restrictions are offered, and custom tools include async tools. The memory tool is available too, although its helpers are in beta.

*How tools get called.* Parallel tool use, forced tool use and programmatic tool calling are supported. His streaming interface is covered by message streaming and fine-grained tool streaming. For final reports he relies on structured outputs, which include strict tool use and typed structured output helpers. He flags two dependencies as beta: the tool runner and the MCP connector, along with its client-side MCP helpers.

*Caching.* Prompt caching comes with both durations, 5 minutes (the default) and 1 hour, plus automatic caching, explicit cache breakpoints and cache diagnostics.

Two checks remain. Availability on the offering doesn't tell him which models support a feature, so he reads the **Availability** section of each feature's page. One feature he wants appears neither among the supported features nor under "Features not supported", so he asks his Anthropic account representative whether it's available.